**Plugin settings when installing from VS Code**

Rafael, a front-end developer, installs a design-token plugin through the Manage plugins dialog in the Claude Code VS Code extension. A form asks for one value, though the plugin has four settings. His colleague, on an older version, saw no form at all.

Both results are expected. After an install in that dialog, a form asks only for unset `userConfig` options (the settings a plugin declares for its users) that are marked `required` and have no `default` value. Rafael sets the other three by opening the plugin's options form.

Before v2.1.285, installing from the Manage plugins dialog showed no options form. On such a version, his colleague sets the values from a terminal session of Claude Code:

```text
/plugin configure <plugin>@<marketplace>
```

Here `<marketplace>` is the catalog the plugin was installed from.